# Worked example: two repositories that aren't on the laptop

Priya uses Claude Code and has two jobs today. Neither codebase is checked out on her laptop. For each job she has to settle two things: the execution environment, which is the machine where Claude edits files and runs commands, and the interface, which is where she types prompts and follows Claude's work.

**Job one: a service that lives on her dev box.** She can log in to the dev box over SSH, and the code is already there. That matches Claude Code's SSH environment, where code runs on a remote machine the user can reach over SSH, such as a dev box or the user's own VM. She opens the desktop app and works in an SSH session. The interface is the desktop app, and the execution environment is the dev box, so edits and test runs take place on the dev box.

**Job two: a cleanup task in another team's repository.** She has no local copy and would like to offload the work. The Cloud environment fits both needs. Its code runs on Anthropic-managed VMs or, if her organization operates self-hosted environments, on those.

Both choices move execution off her laptop, but to different places. SSH targets a particular machine that she logs in to. Cloud targets VMs that Anthropic manages or environments that her organization runs.

The desktop app is only one of the ways into Claude Code. The others are the terminal, IDE extensions, claude.ai/code, Remote Control, and CI/CD pipelines.